A rejected address in the Claude Enterprise MCP tunnel stack calls for a judgment before any edit: is this MCP server address legitimate? If not, don't allow it. If so, as with a server in a Kubernetes Service range outside RFC 1918, find the smallest range that includes it, and gather the private ranges where the other servers sit. IP validation stays on throughout. Those ranges together form the list in `upstream.allowed_ips`, the `mcp-proxy` field to edit after an `IP validation failed` log message:

```yaml
upstream:
  allowed_ips:
    - 10.0.0.0/8
    - 100.64.12.0/22   # example: a cluster Service range outside RFC 1918
```